**Cowork sessions on the user's machine: where policy comes from**

Cowork, in the Claude Desktop app, runs its sessions on Claude Code. Inside a Cowork session, Claude Code never fetches server-managed settings from the claude.ai admin console, and signing in with a Team or Enterprise account doesn't change that. The policy that applies depends on where the session runs. When it runs on the user's machine, Claude Code by default reads that device's MDM or OS-level policy and its managed settings file, so administrators should deploy their policy on the device.